Lucia writes the instructions for a pet-supply shop's assistant. She has two new rules: one about how checkout is handled in most conversations, and one about filling in the arguments of a single search tool. Her draft puts the first in an on-demand skill and the second in the system prompt.

The commerce-architecture skill of the commerce-builder plugin (anthropics/commerce-agents) warns against both placements. A rule that applies on most turns does not go in a skill; it belongs in the static prompt, built by `build_static_system` in each role's `prompt.py`. A rule for one tool does not go in the prompt; it belongs in that tool's description, built by `build_tools` in each role's `tools/registry.py`. Skills are for the minority of requests that need a multi-step procedure.

Lucia moves the checkout rule to the static prompt and the argument rule to the tool description.